**Q: I've got a trained MultiVI model and I'm curious which open chromatin regions might regulate which genes. What approach would I take?**

That task is called peak-to-gene linking. The MultiVI reference of the scvi-tools skill, in the bio-research plugin (anthropics/knowledge-work-plugins), describes it as a way to identify regulatory relationships. The approach correlates the accessibility of ATAC peaks with gene expression, for peaks that lie near gene promoters. It works on values imputed by the trained model, one call per modality:

```python
rna_imputed = model.get_normalized_expression()
atac_imputed = model.get_accessibility_estimates()
```

`get_normalized_expression()` supplies the RNA side, and `get_accessibility_estimates()` supplies the ATAC side. The correlation between them requires genomic coordinates, and the reference leaves that step for you to write.